**Authenticating to a telemetry collector with a script**

A collector that expects a credential, such as a bearer token in an `Authorization` header, can get it from a script on each device running Claude Desktop on third-party (3P). The script's output has to be a JSON object of headers:

```json
{"Authorization":"Bearer <token>"}
```

To have the app use it for the OpenTelemetry export, put the script's full path in the `otlpHeadersHelper` key.